**How does Claude Code decide between SSH and HTTPS when someone adds my marketplace? I'd like to control it.**

You control it through the form of the `/plugin marketplace add` command you hand out. An address shaped like `git@host:path.git` is cloned over SSH, and one shaped like `https://example.com/repo.git` over HTTPS. The GitHub shorthand `owner/repo` is the one case decided at run time. Claude Code first tests the connection with `ssh -T git@github.com`, and a successful test leads to an SSH clone. When the test fails, or the SSH clone itself fails, Claude Code usually falls back to HTTPS. A user without a GitHub SSH key can skip that test by setting `CLAUDE_CODE_PLUGIN_PREFER_HTTPS=1`.